**Keeping irrelevant search results out of Claude's context**

*We use web search on the Claude API, and I worry about raw results eating tokens. A colleague mentioned "dynamic filtering." What does that actually do?*

Dynamic filtering is a feature of the web search and web fetch tools. Claude writes code and executes it to filter search results before they reach the context window, the material that the model works from when it answers. The benefits are better accuracy and better token efficiency, which speaks directly to your concern.

You get it with `web_search_20260209`, `web_fetch_20260209` and later versions of those tools, on Claude 4.6 and later models, Fable and Mythos included. With those versions it activates automatically.